`accessfy-audit` is a component of Accessfy Accessibility Checker – WCAG 2.2, a plugin in the Claude marketplace. Using the Accessfy tools, it checks web pages, HTML, Word/PDF documents and PDF forms for WCAG 2.2 accessibility problems. Its listed description adds further work: getting proof for a finding, simulating a screen reader, saving reports and fixing problems.